# Reference card: matching a question to a Claude API usage filter

On the Claude API's beta endpoint `GET /v1/organizations/analytics/usage`, a filter narrows which token usage is counted, while a `group_by[]` dimension splits the result into rows. The endpoint requires an Admin API key or the `read:analytics` scope and returns a 400 error for organizations with HIPAA readiness enabled. Every array filter below accepts at most 100 items.

| Question | Filter | Breakdown |
|---|---|---|
| Which Claude Managed Agents agents' sessions? | `agent_ids[]` | `agent_id` |
| Sessions started by which deployments? | `deployment_ids[]` | `deployment_id` |
| Sessions run in which environments? | `environment_ids[]` | `environment_id` |
| Which kind of identity? | `actor_types[]` | `actor_type` |
| Which Claude Tag spend category? | `claude_tag_categories[]` | `claude_tag_category` |
| Which Slack user? | `claude_tag_user_ids[]` | `claude_tag_user_id` |
| Which context-window pricing tier? | `context_windows[]` | `context_window` |
| Which inference region? | `inference_geos[]` | `inference_geo` |

Several filters take fixed values. The identity kinds are `api_actor`, `federated_actor`, `service_account_actor` and `user_actor`; federated identities lack a tagged ID, so they are selected with `actor_types[]` and not `actor_ids[]`. The pricing tiers are `0-200k` and `200k-1M`. The regions are `global`, `us` and `not_available`, which catches rows with no region set.

Claude Tag means Claude in Slack. Its categories are `dm`, `engaged`, `monitoring`, `proactive` and `scheduled`, and usage without a category never matches the category filter. The user filter expects Slack user IDs like `U0123ABCDEF` instead of claude.ai user IDs, and it never matches usage from outside Claude Tag or Claude Tag usage that is not attributed to a single user.